Contending with AI-accelerated attackers requires security operations that run fast enough, and Anthropic has written up how to run agentic security operations at that speed, under the label Agentic SOAR. Regulated industries, among them healthcare, finance and government, get coverage of compliance alignment in the same document. That document is "Zero Trust for AI agents," a guide Anthropic published on May 27, 2026.